**Team conventions for a C# service that calls the Claude API**

These conventions cover how code built on the Anthropic C# SDK obtains credentials and extracts text from replies.

**1. Construct the client with no arguments by default.** `AnthropicClient client = new();` takes its credentials from the environment. Any of three sources can supply them: the `ANTHROPIC_API_KEY` variable, the `ANTHROPIC_AUTH_TOKEN` variable, or an `ant auth login` profile. This form is preferred on development machines.

**2. Never write a key into source code.** The rule holds for both ways of creating the client.

**3. Set `ApiKey` only when a specific key must be injected.** The value is read from a variable, and the program fails immediately if the variable is absent:

```csharp
AnthropicClient client = new() {
    ApiKey = Environment.GetEnvironmentVariable("MY_API_KEY") ?? throw new Exception("MY_API_KEY is not set")
};
```

**4. Do not assign `ApiKey` as an optional override.** Any assignment, including null, keeps the client from reading an `ant auth login` profile. Code that should use the profile leaves the property untouched.

**5. Unwrap content blocks before filtering them.** The entries of `response.Content`, where `response` is the result of `client.Messages.Create`, are `ContentBlock` union wrappers. `.Value` returns the variant object inside, and LINQ's `OfType<T>` then selects the wanted kind:

```csharp
var variants = response.Content.Select(b => b.Value);

foreach (var text in variants.OfType<TextBlock>())
{
    Console.WriteLine(text.Text);
}
```

`TextBlock` is defined in `Anthropic.Models.Messages`. When a feature needs the model's thinking blocks instead of its answer, the pattern stays the same and the filter becomes `variants.OfType<ThinkingBlock>()`.